**I told Claude Code "remember: always use pnpm, not npm" and expected it to show up in CLAUDE.md, but the file didn't change. Did it ignore me?**

Probably not. A request to remember something is saved to auto memory, the notes Claude keeps for itself, rather than to CLAUDE.md. The same goes for a request like "remember that the API tests require a local Redis instance." To get an instruction into CLAUDE.md, name the file when you ask, for example "add this to CLAUDE.md." You can also run `/memory`, select the CLAUDE.md entry and edit the file yourself. The `/memory` command also lets you open what Claude saved to auto memory.